**Q: I'm building a little inbox for Zoom Phone voicemail, and users want two buttons: mark as read, and delete. Which permissions go with those?**

Each button maps to its own OAuth scope. According to the granular scopes reference in the Zoom plugin, a partner-built Claude plugin in Anthropic's knowledge-work-plugins repository, marking a message read goes through the endpoint "Update Voicemail Read Status", which uses `phone:update:voicemail`. Deleting goes through "Delete a voicemail", which uses `phone:delete:voicemail`. The reference lists each one unsuffixed and with the `:admin` and `:master` suffixes:

```
phone:update:voicemail
phone:update:voicemail:admin
phone:update:voicemail:master
phone:delete:voicemail
phone:delete:voicemail:admin
phone:delete:voicemail:master
```

The resource, `voicemail`, is the same for both endpoints, and only the action changes, from `update` to `delete`.